`follow_up_deep_research` is the tool that the `cocounsel-legal:deep-research` skill names for continuing an existing Westlaw Deep Research conversation. If the user asks a follow-up question on the same topic, the skill tells Claude to use it with the same `conversation_id`, the identifier that was returned when the original research started, rather than starting a fresh research session. The skill is part of the CoCounsel Legal plugin in the anthropics/claude-for-legal repository.